**`confirm:nextField` in Claude Code**

`confirm:nextField` is a Claude Code keybinding action in the `Confirmation` context, the context for permission and confirmation dialogs. Its default key is Tab. Despite the name, what it does is turn fast mode on or off in the dialog opened by the `/fast` command. A different key can be assigned in a `Confirmation` block of `~/.claude/keybindings.json`.